**File frame size with and without content (Inference hooks)**

A file frame, the request Inference hooks sends to an AI security server about an upload, is small when it omits the file. Once content is included, the frame runs about a third larger than the file itself. At the default file size limit of 30 MiB, that works out to as much as about 40 MiB. Default request body limits on many servers fall far below that figure. Inference hooks require Claude Enterprise, and the file checks that generate these frames are in beta.